The Claude Code Analytics API is free to call. Anthropic doesn't charge for requests to this Admin API endpoint, which returns an organization's daily aggregated Claude Code metrics. The `estimated_cost` values inside its responses are a separate matter: they give the estimated cost, in cents USD, of the Claude Code usage for each Claude model being reported, not a fee for retrieving the report.